**Two access tokens, both meant for admin work: one from a federation rule, one from the `ant` CLI. Are they interchangeable for inviting an admin?**

They aren't. Managing admins through the Admin API means inviting an admin, giving a member the admin role, or changing or removing an admin, and the origin of the token matters. A token from a federation rule can't do any of this, even with the `org:admin` scope.

The token you get by signing in with the `ant` CLI can, under two conditions. You must be an admin of the Claude Console organization yourself, and if IP allowlisting is on, you must use the token from an address on the list.